**Claude's OAuth client (CIMD)**, shown as **Use Claude's published identity** in some forms of the **Add custom connector** dialog, is the recommended **OAuth client** option for a custom connector in Claude. CIMD stands for Client ID Metadata Document. Anthropic hosts this document, and the server reads Claude's client details from it. There is nothing for you to set up, but the option works only with a server that supports the method.